Out of every 100 inquiries sent to a Claude customer support chatbot, a typical goal is for 70 to 80 to be handled successfully by the chatbot with no human agent stepping in. The complexity of the incoming inquiries affects what is realistic, so the target depends on the kind of questions that customers bring. This share of inquiries is a business-impact metric known as the deflection rate.